Model refusals get graded in a Claude API eval; the harness does not classify them as errors. When the model declines a case, that outcome is recorded under a metric dedicated to refusals. The separate metric prevents two kinds of zero from being summed: a refusal-zero, where the model declined, and a capability-zero, where the model lacked the ability to produce a correct answer.